**Q: I'm a photo editor, and I often need shots of a specific person at a specific event. With Getty Images in Claude, am I limited to generic keywords, or can I be more precise?**

You can be more precise. According to its Claude marketplace listing, the Getty Images MCP server accepts queries by keyword, event, date, or person. The listing says those queries run against Getty Images' full library, which spans photography, illustrations, and footage. It names two purposes for the search: finding editorial imagery that matches real-world moments, which fits your case, and finding imagery for brand-driven creative work. An existing Premium Access subscription or Editorial Subscription permission is required to use the server.